Before dawn, a florist's buying agent on `claude-sonnet-5` compares two wholesale flower markets. When one market's page title changes, the developer's code reports that tab alone, treating the report as a change log.

A `browser_state` block, the content block through which an application describes its tabs to the browser use tool (`browser_toolset_20260801`), is a snapshot. Its `tabs` array holds every tab open after the call, whether it changed or not:

```json
{
  "type": "browser_state",
  "tabs": [
    { "tab_id": "tab-1", "title": "Roses", "url": "https://example.com/roses" },
    { "tab_id": "tab-2", "title": "Tulips", "url": "https://example.com/tulips", "active": true }
  ]
}
```

One entry, and only one, carries `"active": true` whenever the list has anything in it. The remaining entries can omit `active`, as the roses tab does here. If the agent has closed everything, an empty `tabs` array is allowed.